**What is Intuit QuickBooks in Claude, exactly? Is it a separate app?**

It is a plugin for Claude. Intuit QuickBooks in Claude lets you do bookkeeping work in QuickBooks directly from Claude: you can categorize transactions, reconcile accounts, and manage bills. You add it from the Plugins page (claude.ai/plugins) and connect it by signing in with your Intuit account.

The plugin is available in the United States for all Claude plans on web and desktop. Some features depend on your QuickBooks plan, and on Team and Enterprise plans an Owner or Primary Owner needs to add the plugin and connector first.